For free-trial estimates, which the vendor pays for, the developer of a moving-company estimate writer strips out the customer identifier. Later, each mover's usage looks smaller than the work done for it.

The identifier should have stayed. In Linked billing, a beta feature of the Claude API, every request for a customer goes out as the vendor's operator service account and carries the customer's user profile ID in the `anthropic-user-profile-id` header. That header decides whose usage the request counts in, no matter who pays. The SDK sets it from its user profile parameter, which in Python is `user_profile_id`:

```python
client = anthropic.Anthropic()

message = client.messages.create(
    model="claude-opus-5-6",
    max_tokens=1024,
    messages=[{"role": "user", "content": "Hello, Claude"}],
    user_profile_id="uprof_01HV9Z",
)
```

This call has no `billing_policy`, so the vendor pays and the profile records the usage. An organization that Anthropic has limited to billing customers can't pay for requests itself.